**Q: Claude Code just asked whether I want to keep or delete a plugin because its source is gone. How did it know? Is it contacting servers on its own?**

Yes. Claude Code 2.1.359 (January 5, 2027) added a background check that runs in interactive sessions when auto-update is on. If a skill, plugin or marketplace comes from a source that is no longer available, Claude Code asks you whether to keep it or delete it.

To find that out, the check contacts the host of each source, and it can use your git login for private repositories. If you don't want those requests, turn the check off with `CLAUDE_CODE_DISABLE_NONESSENTIAL_TRAFFIC`.